`claude_tag_category` gives the spend category for Claude Tag (Claude in Slack) on rows from the legacy Claude Enterprise endpoint `GET /v1/organizations/analytics/user_usage_report` (scope `read:analytics`). The values are `engaged` (a person addressed Claude in a channel or thread), `proactive` (Claude responded without being addressed), `scheduled` (a scheduled routine ran), `monitoring` (Claude watching a channel it was asked to monitor) and `dm` (direct messages with Claude). The field is populated only when `claude_tag_category` is in `group_by[]`, and it is null for usage that is not Claude Tag. New categories may be added over time. This endpoint leaves out Claude Tag usage in Slack channels that has no user account.